Whether an agent built on the Claude Agent SDK seeks approval before it uses a tool depends on which of six modes it runs in. The choices are `"plan"`, `"auto"`, `"default"`, `"dontAsk"`, `"acceptEdits"` and `"bypassPermissions"`, the last of which belongs only in isolated environments. The chosen string goes into the permission mode option, whose name follows each language's style: TypeScript code writes `permissionMode`, and Python code writes `permission_mode`.